Resumable Messages doesn't let a second model pick up a half-written report in mid-thought after a refusal when no tool result follows the text. In this Claude API beta (header `resumption-2026-10-08`), a model such as `claude-fable-5-1` may write half of a long report and then refuse. The model that takes over isn't shown that partial report, so it begins the text again after the `fallback` block. The application removes the first half-report from its display and keeps its complete blocks in `messages`.